One confirmation type covers two kinds of tool call in Claude Managed Agents. The Anthropic Java SDK's beta stream reports agent tool calls through `isAgentToolUse()` / `asAgentToolUse()` and MCP tool calls through `isAgentMcpToolUse()` / `asAgentMcpToolUse()`, so detection needs two branches. Because both variants offer `evaluatedPermission()` and `id()`, the reply code is shared: either ID goes into `BetaManagedAgentsUserToolConfirmationEventParams`. This example denies a paused MCP call.

```java
var call = event.asAgentMcpToolUse(); // asAgentToolUse() has the same two accessors
if (call.evaluatedPermission().equals(Optional.of(BetaManagedAgentsAgentEvaluatedPermission.ASK))) {
    client.beta().sessions().events().send(session.id(), EventSendParams.builder()
        .addEvent(BetaManagedAgentsUserToolConfirmationEventParams.builder()
            .toolUseId(call.id())
            .result(BetaManagedAgentsUserToolConfirmationEventParams.Result.DENY)
            .build())
        .build());
}
```